**Q: Part of my project just isn't making sense to me, however many times I reread my notes. Can Claude do anything beyond handing me more paragraphs?**

Yes. With Claude, Anthropic's AI assistant, you can create visualizations, which are useful for working through the parts of a project that aren't clicking. If rereading hasn't helped, tell Claude which piece you're stuck on and ask it to help you visualize that piece.

Claude 101, the introductory course on Claude Academy, lists creating visualizations among the ways Claude can support a work project. It appears alongside pulling in data from your team's tools to see what to prioritize, and returning to different pieces of the project where you left off.